A translation agency built a chat bot that lets project managers paste a claude.ai project ID and assign a billing code. Whenever the underlying request comes back `404`, the bot replies, "That project doesn't exist." One manager objects that she has the project open in another window.

She can be right. The bot calls the Admin API project tag endpoints, in beta for eligible Claude Enterprise organizations, which read and set labels such as `cost_code` on projects. There, `404` doesn't prove absence. Deleted projects and other organizations' projects return it, but so do projects protected with trusted devices and projects that claude.ai creates for a feature of its own, among others.

A more accurate reply is "This project couldn't be tagged," followed by the possible causes. The bot can also remind people that a classic project's ID starts with `claude_proj_` and isn't the ID in its claude.ai URL.